Each MCP Server in the Model Context Protocol (MCP) acts as an interface to an outside service, such as GitHub, AWS, or a database. It works as a wrapper around that service and provides pre-built tools that a developer can use immediately. A GitHub MCP Server, for instance, can hold a get_repos tool made of a schema and a function, and that tool calls GitHub for an application built with Claude.